Chronograph shortened the ramp-up period for its new hires after adopting Claude Enterprise, according to Anthropic's case study on the company. Newly hired staff at the private equity portfolio monitoring and analytics firm previously needed 2+ months before they were contributing. With Claude, the case study reports, they are able to contribute in Week 2.